**YAML usually doesn't care whether I quote strings. Is the Claude Approvals policy file pickier?**

It is. In `.claude/approvals.yml`, wrap every purpose, every `paths` pattern and every condition in double quotes. Keys go in lower case, and so do fixed values like `observe` and `approves`. This rule shows both conventions:

```yaml
  - purpose: "A change takes two people. When Claude's review passes, one is enough and Claude approves."
    paths: ["**"]
    verdict: { claude: comments, seats: 2 }
    override:
      - { if: "claude/code_review = pass", verdict: { claude: approves, seats: 1 } }
```

Check your key names carefully too. Claude Approvals refuses a file containing an unknown key, so a single misspelled key is enough for the whole file to be refused.